**Tool runner: which loop steps it takes over**

The tool runner, found under the beta messages namespace of the Claude SDKs, performs the agentic loop that developers otherwise write themselves. That loop has five steps: call the Claude API, check `stop_reason`, run the tools Claude asked for, append the results, and repeat. Three chores are also handled internally: wrapping tool errors, formatting results, and managing the conversation. In Python the entry point is `client.beta.messages.tool_runner()`.